When Claude Desktop moves a local project to someone's Claude account as a private project, the owner's role on it is an automatic grant. The Claude Compliance API feed at `GET /v1/compliance/activities` reports it as a `role_assignment_granted` activity whose `basis` field, the stated reason for an automatic grant, reads "desktop_project_move". That value dates from November 2026. Earlier moves have no `basis` at all, so searching for the value will not find them.